A travel-guide publisher keeps research, editing and layout agents in three separate environments of self-hosted Claude Managed Agents on Kubernetes. Near the end of a database restore, the operator runs one Helm command and is about to tick off "sandboxes started" for everything.

One run covers one environment. The sandbox chart, `kubernetes/chart`, is deployed separately for each, from the old archive's top directory:

```bash
helm upgrade cma kubernetes/chart --namespace cma -f cma-values.yaml --wait
```

For every environment, swap in its own Helm release name (`cma` here), namespace (the value after `--namespace`) and sandbox values file (`cma-values.yaml`). The publisher therefore runs the command three times. Deploying the chart restarts the dispatcher. It also permanently deletes the `/workspace` files of sessions created since the backup, even with idle cleanup off, so save wanted files first and start any stopped workers before it.